What should a team do when rewriting the code cannot remove a history edit? On Claude API models with preserved thinking, Claude Fable 5.1 among them, such an edit invalidates later thinking blocks, and background compaction without the `compact-2026-09-04` beta is one example. The deliverable is then a decision backed by a cost measurement. The team records the chosen setting and its cost so nobody reopens the question, keeps logging `input_transformations` or the 400s, and writes the choice explicitly into `prefix_mismatch_behavior` as `"drop_block"` or `"error"`, avoiding the latter in production while an unfixed cause is outstanding.